**Two documents, one question, one request (Python SDK)**

Getting a cited answer from documents in hand takes a single Messages API call. The user message lists the documents first and the question last, and citations, off by default, are enabled on each document. In the Anthropic Python SDK the documents are `SearchResultBlockParam` values and all text is `TextBlockParam`.

```python
from anthropic.types import TextBlockParam, SearchResultBlockParam

client = Anthropic()

response = client.messages.create(
    model="claude-opus-5-6",
    max_tokens=1024,
    messages=[{
        "role": "user",
        "content": [
            SearchResultBlockParam(
                type="search_result",
                source="https://docs.company.com/api-reference",
                title="API Reference - Authentication",
                content=[TextBlockParam(type="text", text="Keys can be generated from the dashboard.")],
                citations={"enabled": True},
            ),
            SearchResultBlockParam(
                type="search_result",
                source="https://docs.company.com/quickstart",
                title="Getting Started Guide",
                content=[TextBlockParam(type="text", text="Initialize the client with your API key.")],
                citations={"enabled": True},
            ),
            TextBlockParam(type="text", text="Where do I get a key, and how do I use it?"),
        ],
    }],
)
```